**Am I right that, by Gradial's own description, its agents still wait for a marketer to hand them a job, and the proactive version is a forecast?**

Yes. Anish Chadalavada, co-founder of the enterprise marketing platform Gradial, drew that line in Anthropic's case study on the company. "The broader direction is toward more intelligent execution," he said. He described the present state this way: "Today, a marketer assigns a job and Gradial executes it." The rest was his prediction: "Tomorrow, marketers lay out the strategy and vision, and agents proactively execute it, recommend optimizations, and make improvements continuously." In the future he described, marketers would still set the strategy and vision, while agents would take on execution, optimization suggestions and ongoing improvement.